How can Claude use a server that nothing outside your network is allowed to call into? The connections have to begin on the inside. When they start within your network, the firewall needs no inbound rules, and Claude still gets a path to the private Model Context Protocol (MCP) server. That path is called an MCP tunnel. You can request it as a research preview on Claude Platform, or ask your Anthropic account team for it on Claude Enterprise, where it is available.